A marketing director at a blender company sees a rival's ad saying its machine crushes ice twice as fast as hers, and she asks in-house counsel whether the claim is worth challenging. Counsel can run the infringement-triage skill from the ip-legal plugin in the anthropics/claude-for-legal repository. In its trademark mode, a competitor's comparative ad or claim about product attributes is analyzed under Lanham Act § 43(a), 15 U.S.C. § 1125(a). The skill tells Claude to walk the elements of materiality, falsity or misleading nature, deception, commercial speech and injury. Claude then flags whether the statement is literally false, implicitly false or puffery. That sorting matters because puffery is not actionable. Claude also notes what substantiation evidence the claimant has or still needs. The result is a triage for attorney review and does not find that the ad is unlawful.